To decide whether an MCP server can be reached through an MCP tunnel in Claude Enterprise, check its transport, its authentication and its fit with the limits for MCP servers. The transport has to be Streamable HTTP, and the server has to require OAuth. A server on another transport, one that doesn't require OAuth, or one outside those limits fails the tunnel's prerequisites.